**Members holding administrative roles: protected from Admin API writes**

A member with an administrative role, for instance owner or membership admin, cannot be modified or removed through the Admin API in a Claude Enterprise organization. That rules out changing their role by API request, and it rules out removing them with `DELETE /v1/organizations/users/{user_id}`. Administrative roles are assigned in claude.ai organization settings, not through code.